Acceptance criteria for the coding agent in Anthropic's archived long-horizon demo come from a list of end-to-end user scenarios in the build plan, and the same list guides test writing. Between 8 and 12 scenarios are requested, together exercising the whole application. Every one describes a workflow, lists its actions step by step, and states what should happen at each step. They are written in the `final_integration_test` element of `BUILD_PLAN_TEMPLATE.md` in riv2025-long-horizon-coding-agent-demo.